**What does `Invalid request header from the environment · Fix the environment variable` refer to? I haven't touched my auth token or set any custom headers in Claude Code.**

It points at a different variable. Claude Code copies values from some other environment variables into request headers, and `CLAUDE_AGENT_SDK_CLIENT_APP` is one example. This message means such a value holds a character an HTTP header can't carry: a line break, a NUL byte, or a character above `U+00FF`. Claude Code stopped the request before sending it. You don't have to guess which variable is responsible, because the description at the end of the message names it. Set that variable again with a clean value. The check applies to the Claude API directly and to LLM gateways, not to providers such as Amazon Bedrock.